Up to half of the weekly usage limits on a Claude Pro plan or a standard Team seat can be spent on Fable 5.2, Fable 5.1, or Fable 5 at no extra cost between November 9, 2026 and November 16, 2026 at 11:59 pm PT. These subscribers ordinarily pay for Fable models with usage credits. Billing to usage credits, when the subscriber has them turned on, applies again after the 50% share runs out or the period closes. This arrangement is the week of included Fable models in the Claude Fable 5.2 launch offers.